**Q: To revise one bit of a Claude draft, I have to copy it into another editor or write "in the third paragraph, second sentence..." Correct?**

Neither step is required. In-place draft editing, part of Claude's Artifacts feature, lets you point at the text directly. A draft Claude writes in chat or Cowork opens next to the conversation; you select the passage and say what you want different, and Claude changes that spot. Because your selection marks the location, there is nothing to describe. Anthropic's changelog states it as "You don't have to switch apps or describe which paragraph you mean." The request you type can be about the change alone, such as "make this more formal," and the edit happens in the draft where you selected.